**Claude Sheets**

Claude Sheets is a spreadsheet, in beta, that Claude builds and edits with the user. It can include tabs, formulas, formatting, and drop-downs, and Claude often generates it from just a prompt, such as a request for a campaign tracker or a hiring budget. Claude can edit in the cells and outlines each new edit so the user can track changes. Sheets can be shared with a team so that people and Claude work on them together.